**Q: I've written a few skills for chores I do constantly in Claude Code, but I still have to remember to trigger them. Any trick for that?**

Pair the skill with `/loop`. The Claude Code team suggests experimenting with turning your most common workflows into a skill plus a loop, so that the skill runs on a recurring interval.

A skill is a repeatable workflow that you check into `.claude/skills/<name>/SKILL.md` and share with your team. `/loop` schedules a recurring task locally on your machine for up to 3 days at a time. One loop that the team runs shows the shape, an interval followed by a command:

```
/loop 1h /pr-pruner
```

It closes out stale PRs every hour. Substitute your own skill's command and interval.